At home, Olu sees gray predicted text in the Claude Code input box. At work, where Claude Code runs through Amazon Bedrock, it never shows up, even after he set `"promptSuggestionEnabled": true` in his settings file.

Those predictions are prompt suggestions, and they need a claude.ai or Console account with telemetry on. On Amazon Bedrock, Google Cloud's Agent Platform, and Microsoft Foundry, the `promptSuggestionEnabled` key has no effect. The same holds when telemetry is turned off, such as by `DISABLE_TELEMETRY`. In all of these cases only one thing turns suggestions on, the environment variable `CLAUDE_CODE_ENABLE_PROMPT_SUGGESTION=1`.

Olu sets it in his work shell before he starts Claude Code:

```bash
export CLAUDE_CODE_ENABLE_PROMPT_SUGGESTION=1
```

A colleague who has turned telemetry off would need the same variable.